**I entered the Claude for Government bootstrap URL in Claude Desktop's configuration window. What do I click now, and how do I know which account I ended up with?**

Click **Apply Changes**, then **Save & Restart**, and wait for Claude Desktop to relaunch. The sign-in screen will now list **Sign in with your organization** next to the claude.ai option. Select it, sign in with your agency credentials in the browser, match the pairing code, and approve. Back in the app, you'll see **Continue as** followed by the email address that signed in. Make sure the address is your own before clicking **Continue**.